Colors, sizes, hyperlinks and paragraph styles in a Zoom meeting chat message are applied with an attributes value passed first, followed by the range. In the Zoom Windows Meeting SDK, as listed in the partner-built Zoom plugin's chat example, text color uses `FontColorAttrs`, background color uses `BackgroundColorAttrs`, size uses `FontSizeAttrs`, links use `InsertLinkAttrs`, and the H1, H2 and H3 paragraph styles use `ParagraphAttrs`. The methods that accept them sit on the message builder, `IChatMsgInfoBuilder`:

```
SetFontColor(FontColorAttrs, start, end)
SetBackgroundColor(BackgroundColorAttrs, start, end)
SetFontSize(FontSizeAttrs, start, end)
SetInsertLink(InsertLinkAttrs, start, end)
SetParagraph(ParagraphAttrs, start, end)
```